A data engineer at a bicycle-components maker is sketching a nightly job. It would download the objects piling up under `slab/` in the company's bucket and parse them into a dashboard of questions that staff ask their internal warranty-analysis helper.

The job would have nothing to parse. That workspace uses Enterprise Frontier Safeguards (EFS), a Claude Platform beta, and those objects are Sealed Safety Data: prompts, responses, and model reasoning, encrypted in Anthropic's format. Owning the bucket doesn't make them readable to the company's team.

Readable material comes through a different setting. On the Claude Console's Data retention page, select a bucket under the workspace's **Safety Case and Transcript storage**, where Anthropic sends Transcripts and Safety Cases for your team to read. Keep the Compliance API on as well, because requests sent while it is off produce no Transcript.